`/plugin install <name>`, run in a Claude Code session with a plugin name and no marketplace, looks the name up in your marketplaces, the plugin catalogs you have in Claude Code. For example:

```
/plugin install code-review
```

If one of your marketplaces has the plugin, its details open in the `/plugin` panel. If none has it, Claude Code shows `Plugin "<name>" not found in any marketplace`.